Removing the obvious storefront sender from a Gmail inbox does not leave only human mail. After storefront and processor notices about orders placed, payments received, payouts sent and refunds issued are gone, a second tier of automated messages remains, made of SaaS onboarding drips, product newsletters, ad-credit promotions, sign-in notifications and one-time password mail. Anthropic's Small Business plugin calls these layer one and layer two in Trap 2 of its Gmail inbox traps guide.